If a workflow read its agent-identity settings from a pull request's head ref, the PR author could control that configuration and get around the human-approval requirement. The safe approach is to check out the base branch, which `actions/checkout` already does by default under the `pull_request_target` trigger, and never the PR head. This warning applies when agent identities come from a YAML file in place of inline inputs, an option set through `config_file` in Agent Approval Check from anthropics/claude-code-action.